`is_backgrounded` on `SDKTaskStartedMessage` tells a TypeScript Agent SDK app (v0.3.238 or later) how Claude Code started a task. It is set on `"local_agent"` (subagent) and `"local_bash"` (Bash command or Monitor watch) tasks. `true` means the task runs in the background. `false` means it runs in the foreground, and the tool call that started it stays blocked until the task finishes or moves to the background. Resumed subagents always report `true`. A later move to the background arrives as a `task_updated` message, with no second `task_started`.

```typescript
if (message.type === "system" && message.subtype === "task_started") {
  console.log(message.task_type, message.is_backgrounded);
}
```